The RingCentral Chat plugin, which connects Claude to RingCentral Team Chat and is currently in Beta, provides nine tools. Its Claude marketplace listing names them as follows:

```
about_ringcentral_mcp_tools
find_person
manage_adaptive_card
manage_chat_item
manage_incoming_webhook
manage_post
manage_team
read_team_chat
send_post
```

Since this is a Beta connector, the listing cautions that functionality and server features may evolve based on community and user feedback.